The head of a four-person development team at a travel agency has to choose one training item for the team's Friday afternoon. Before assigning anything, he wants to know exactly which topics it addresses, because his developers are designing a trip-planning agent with Claude on Vertex AI.

One option is the on-demand technical workshop "Building with Advanced Agent Capabilities for Claude on Vertex AI", found among Anthropic's webinars on claude.com. It covers three capabilities for advanced AI agents. The first is multi-layered memory architectures that persist and learn across sessions. The second is advanced reasoning patterns that enable multi-step planning and self-correction. The third is custom tool integrations for Claude on Vertex AI. The workshop presents these as capabilities that unlock advanced agents, and it shows both how they work in practice and how to implement them in production. He can compare those three topics with the team's design questions.